Hoping to make a museum guide app feel snappier, a developer switched off the reasoning that Claude does before it starts replying. Visitors saw the first words no earlier than before.

Turning off only up-front thinking is a Claude API lever on time to first visible output, the wait until the user sees something. It helps only where replies would open with a long think. If the guide's answers about paintings and opening hours were already starting with little or no thinking, there was nothing for the setting to remove.

The setting can still cost quality, so keeping it here means carrying a risk for no gain. The check to make is whether the app's replies actually begin with a long think; if they do, the change is worth testing on the eval. Some Claude models accept the setting at some effort levels, and others reject it.